**Jumping to another tab or heading in Claude Docs by keyboard**

To move into a different tab of a doc, or straight to a heading, step through rows with the Up and Down arrows and press Space or Return (Enter on Windows) on the one you want. Expanding a row with the Right arrow reveals its subtabs and any headings listed for the current tab; the Left arrow tucks them away. Home reaches the first item, End the last, and Escape dismisses the whole thing. This is how the Claude Docs list of doc tabs behaves when it was opened with the doc tabs button.